For a Claude plugin's expense skill to load when someone brings up a receipt they want reimbursed, the skill has to name that kind of situation where Claude looks for it. The developer therefore lists the circumstances a user would be in. The place for that wording is the `description` line of the `SKILL.md` frontmatter, from which Claude decides when to load the skill:

```markdown
description: File an expense report. Use when the user mentions a receipt, reimbursement, or expense, or asks to submit spending for approval.
```